**Q: New to plugins here. Where do I type the command to install fakechat, and what is the command?**

You type it inside a Claude Code session, because the install command is a Claude Code command. Run `claude` first to start a session, then enter:

```
/plugin install fakechat@claude-plugins-official
```

Here `fakechat` is the plugin, a simple browser UI for sending messages to your session and seeing the replies, and `claude-plugins-official` is the marketplace it comes from.

Installing is only the first step. The fakechat server won't connect until you exit that session and start a new one with the channel flag:

```sh
claude --channels plugin:fakechat@claude-plugins-official
```